An external auditor points at one disposal in a company's crypto books and wants to trace it back to the purchase it came from. The finance manager needs an export that shows the whole path. According to the TRES Finance Report Catalog, the Cost Breakdown Raw Transactions report (API type `COST_BREAKDOWN_RAW_TRANSACTIONS`) is essential when auditors ask "which specific lot was sold".

The catalog lists four uses. FIFO/LIFO verification (first in, first out or last in, first out) is done by checking lot purchase order. Tax-lot tracing shows which acquisitions were consumed. Cross-wallet lot tracking follows lots across wallets. The fourth use is the manager's own case: auditor requests for the full acquisition-to-disposal chain. Columns such as COGS Lot Date and COGS Lot TX Hash carry this lot detail.